**knock-setup**

knock-setup is a skill in the Knock plugin for Claude, a plugin for building notifications with Knock. According to the plugin's listing in the claude.com marketplace, it does three things. It connects Knock to the user's coding agent, it discovers and builds notification workflows, and it recommends how to trigger those workflows from the user's application.